Volunteers at a food bank have started using Claude for flyers, schedules and thank-you notes, with uneven results. The coordinator wants one rule short enough to tape beside the shared computer.

The rule for prompting Claude is to start strong: open with a clear, direct statement that uses an action verb and explicitly defines the task. Clear means simple wording that says exactly what is wanted. Direct means an instruction instead of a question, led by a verb such as "Write," "Create," or "Generate." Starting this way sets Claude up for success and gives much better results right from the start.

Under the rule, the coordinator can add a sample: replace "Any ideas for thanking donors?" with "Write a thank-you note for people who donated canned goods this month."